**An agent overwrote a useful memory: which feature helps?**

When a memory in a Claude Managed Agents (beta) memory store has been changed for the worse, two questions follow: what happened to it, and what did it say before? Both auditing and rolling back rely on memory versions, the immutable snapshots recorded for each mutation. ListMemoryVersions shows the sequence of changes, and GetMemoryVersion retrieves the full text of a chosen snapshot. A third operation, RedactMemoryVersion, clears a snapshot's text. All three sit under `/v1/memory_stores/{memory_store_id}/memory_versions` and require the `agent-memory-2026-07-22` value in the `anthropic-beta` header.